The reference flow for macOS Meeting SDK apps in the partner-built Zoom plugin (GitHub repository anthropics/knowledge-work-plugins) is a chain of four components:

```text
macOS App -> Meeting Coordinator -> Backend Signature Service -> Meeting SDK
```

Each component has one thing attached to it. User actions feed into the macOS app. The meeting coordinator, which is the state machine for joining and starting meetings, holds state and retry policy. Role/token policy sits with the backend signature service, and the Meeting SDK reports through service delegates.